**Q: Two on-call admins both fired the sign-out for the same Claude Enterprise member. Did the duplicate break anything?**

No. The beta Admin API endpoint `POST /v1/organizations/users/{user_id}/sign_out` is safe to repeat. A request that finds nothing left to end still returns 200. If the member gained a session, trusted device or OAuth token between the two calls, the second call ended it.

Repeating is also the fix for a partial failure. A 503 means that a service the request needs is temporarily unavailable. Whatever the request had already ended stays ended, and sending it again ends the rest. So if one admin saw a 503 and the other a later 200, the sign-out completed.